`doesn't show a sign-in there` is one of the messages that Claude Code's `/ship` command prints when it doesn't open a pull request. `/ship` normally opens the pull request itself and reaches GitHub through the GitHub CLI, `gh`. On GitHub Enterprise, the fix for this message is to sign `gh` in to the Enterprise host from your shell, with the server's hostname in place of `HOST`:

```bash
gh auth login --hostname HOST
```

A second message, `can't tell that the remote`, has a different remedy: you push the branch and open the pull request yourself.